**I'm new to Zoom Apps. I assumed my app only ever runs once, either in a meeting or outside of it. Is that how it works?**

Not quite. The zoom-apps-sdk skill in the Zoom plugin from Anthropic's knowledge-work-plugins repository says that a Zoom App can have two instances running at the same time. One is the main client instance, whose running context is `inMainClient`; it suits settings screens and dashboards. The other is the meeting instance, with the running context `inMeeting`, which handles in-meeting features. To pass data from one to the other, the app uses the Zoom Apps SDK's `connect()` and `postMessage()` methods.